Rosa runs the software side of a small music school. Teachers want a Windows desktop program where they can meet students on camera, share a screen of sheet music and keep a recording, and she has decided to build it on Zoom's technology.

The reference that fits her project is the `video-sdk/windows` skill. It belongs to the partner-built Zoom plugin, a Claude plugin for planning, building and debugging Zoom integrations, which lives in Anthropic's knowledge-work-plugins repository on GitHub. The skill covers the Zoom Video SDK for Windows and describes it as a "C++ integration for video sessions, raw audio/video capture, screen sharing, recording, and real-time communication". Her camera lessons, shared screens and recordings all fall within that scope.

Rosa installs the `partner-built/zoom-plugin` directory as a local Claude plugin. The skill's overview file is `skills/video-sdk/windows/windows.md`, which links to `SKILL.md` for the complete Windows development guide.